**Q: Our eval suite passed on Claude Fable 5.1. After migrating to Claude Fable 5.2, do I need to run it again, and is there anything I should add?**

Run it again, and add an effort sweep: the same evals repeated at several effort levels. Begin at `high`, the default for Claude Fable 5.2. The effort parameter controls thinking depth, and adaptive thinking is always on for this model.

Behavior shifts with effort even when your code is unchanged. Claude Fable 5.1 usually follows a line like "answer directly without deliberating," but in Anthropic's testing that didn't stop Claude Fable 5.2 from thinking at `medium` and above. On long, multistep tasks, Claude Fable 5.2 also ends turns before the work is done more often at `low` and `medium`.